# Choosing between a Claude Tag audit, a sync and the Activity Feed

The Claude Tag API (beta, header `experimental-claude-tag-2026-10-21`, Claude Enterprise organizations only) supports several administrative jobs around Claude in Slack. The question you are asking decides which one fits.

**"Why does Claude act this way in this one channel?"** Run an audit. A channel's values can originate in the channel, in its workspace or in the Slack defaults that your organization sets in claude.ai. The API combines the three and names the level behind each value, so you can see which one is responsible and whether it matches your policy.

**"Where is access to this sensitive system attached?"** An audit answers this as well. Access is grouped into Claude Tag Bundles, each a named set of things such as connectors and repositories, and the API shows the places where each Bundle is attached.

**"How is Claude configured in every channel?"** When you have to report on the whole organization, audit all channels.

**"Do the channels match the configuration we keep?"** Use a different approach here: sync settings from version control. That is the route for comparing channels with configuration that you maintain yourself.

**"Who changed this setting?"** Look at Claude Tag Activity Feed events. The audit tells you which level a value comes from, and the Activity Feed is where you find the author of a change.

For the three audit cases, you authenticate with an Enterprise Admin API key, which SDK code picks up from `ANTHROPIC_API_KEY`. The only scope an audit requires is `read:claude_tag`.